**Taking inventory of files and discarding one**

After several Agent Skill runs, a developer may want to print every file with its name and creation time, then drop one that is no longer wanted. The Files API on Claude Platform covers both tasks, shown here with the Anthropic Python SDK:

```python
client = anthropic.Anthropic()

for file in client.files.list():
    print(file.filename, file.created_at)

client.files.delete(file_id="file_011CNha8iCJcU1wXNR6q4V8w")
```

Enumeration of all files comes from `client.files.list()`, while removal by ID is handled by `client.files.delete`.